A solutions architect is preparing a starter template for the teams at a shipping company. Each TypeScript project should reach Claude on Microsoft Azure using Microsoft sign-in, with no secret key in the setup.

The Anthropic SDK for Microsoft Foundry (`@anthropic-ai/foundry-sdk`) covers this with Azure AD (Microsoft Entra) authentication. The template takes four steps: create a `DefaultAzureCredential`, set the scope to `https://ai.azure.com/.default`, build a token provider from the two, and hand the provider to `AnthropicFoundry` with the Foundry resource name. No `apiKey` is passed.

```ts
import { AnthropicFoundry } from '@anthropic-ai/foundry-sdk';
import { getBearerTokenProvider, DefaultAzureCredential } from '@azure/identity';

const credential = new DefaultAzureCredential();
const scope = 'https://ai.azure.com/.default';
const azureADTokenProvider = getBearerTokenProvider(credential, scope);

const client = new AnthropicFoundry({
  azureADTokenProvider,
  resource: 'example-resource',
});
```

Each team substitutes its own resource name for `example-resource`.